**Credentials an MCP client must never see**

To protect the security boundary, a Model Context Protocol (MCP) client is never allowed to see the credentials an MCP server holds for a third-party service. Under the 2026-07-28 MCP specification, they MUST NOT pass through the client in transit, and the server MUST NOT send them to the client afterward. They are a different set from the ones the client presents to the MCP server. These are the third-party credentials a server acquires through URL mode elicitation, the request type that directs a user to an external URL.